**Q: Is there some way to hook Claude up to STAAD.Pro? And if so, who makes it?**

Yes. The OpenSTAAD MCP Server is an MCP server for Bentley STAAD.Pro, and it is made by Bentley Systems Inc. It works through the OpenSTAAD API, which is the route it uses to reach STAAD.Pro features. You'll find it listed as a plugin in the Claude marketplace, where the listing has an "Add to Claude" button. The marketplace's one-line description reads "MCP server for Bentley STAAD.Pro via the OpenSTAAD API." STAAD.Pro itself has to be installed locally and running for the server to work.